**Choosing a test tool for elicitation or sampling rounds in the MCP Inspector**

To watch multi-round tool results (MRTR) on a modern 2026-07-28 MCP connection, pick a tool by the exchange you want. One elicitation round comes from `mrtr_confirm`. For two consecutive elicitation rounds linked by `requestState`, call `mrtr_two_step`. An embedded sampling request that lands in the Inspector's Sampling panel comes from `mrtr_sample`. All three live in a single server that covers every MRTR shape, launched from a clone of the Inspector repository after building its test servers:

```bash
node test-servers/build/server-composable.js --config test-servers/configs/mrtr-showcase-http.json
```